Mei is building an interactive chart that her MCP server displays in a frame inside the host. During testing, two things puzzle her: the frame vanishes when her code sends it to another page, and one button's tool call fails with error `-32602` although her server logs show no request.

Both come from how MCP Inspector v2 sandboxes MCP Apps. An app's frame is held to a policy built from the CSP (Content Security Policy) grants it was approved for. If the frame starts to navigate away from the document the host loaded, the Inspector closes the relay, removes the frame and says why.

The JSON-RPC error `-32602` is the Inspector refusing a `tools/call` before it reaches the server. That happens when the server does not list the tool, or when the tool's `_meta.ui.visibility` excludes `"app"`. Mei should check both, and keep her app on its original document.